**Q: The label on my MCP SEP's pull request doesn't match the status in the file. Which one counts, and can I just fix it?**

A: The file counts. For a Model Context Protocol Specification Enhancement Proposal (SEP), the `Status` field inside the SEP file is canonical, and the matching PR label exists for filtering.

As the author, don't change either one on your own. Ask your sponsor, the person named in the `Sponsor` header, who makes the status changes and keeps the labels. If the sponsor lacks write access to your branch, they set the field through you. One status, `withdrawn`, which applies when an author withdraws the proposal, may be set by either the author or the sponsor.